**Experienced with compaction on demand, new to threads. What exactly triggers the 400 when I combine them?**

Two things do. A Claude API request that includes `thread` fails with a 400 if it sets the `compaction` parameter, or if it sends a `compaction` block carrying a `signature`. Only compaction on demand adds a `signature`, so a signed block in your history came from that feature. Message threads (beta header `message-threads-2026-08-12`), which keep the conversation on the server so you send only new messages, don't support compaction on demand.

The feature's header is not a trigger. You're allowed to send `compact-2026-09-04` on a thread request. Check the request body for the parameter and for signed blocks, since those are what get rejected.